"Cached tokens won't get the surcharge, right?" The question comes from a developer budgeting an appliance-repair chatbot that reuses long cached manuals and keeps inference in the United States on the Claude API.

They do get it. Data residency pricing depends on model generation. On Claude 4.6 and later models, a request with `inference_geo: "us"`, which runs inference only on US-based infrastructure, is billed at 1.1x the standard rate in every token category: input tokens, output tokens, cache writes and cache reads. A month that would cost $300 at standard rates costs $330, however the tokens are split among those categories.

If the chatbot uses Claude Haiku 5.5, long manuals matter too. That model has higher prices for prompts over 100,000 tokens, and the 1.1x multiplier applies to those higher prices as well.